# Troubleshooting: `401 Authentication failed` from an Azure managed identity after using the Connect workload wizard

**Symptom.** An Azure workload with a managed identity obtains its Microsoft Entra ID token and exchanges it for an Anthropic access token through Workload Identity Federation. The exchange comes back as `401` `authentication_error` with the message `Authentication failed`, and the response gives no further detail.

**Check the issuer's lifetime limit.** The federation issuer, Anthropic's record of your Entra tenant, has a `max_jwt_lifetime_seconds` setting. Managed identity tokens can span up to 24 hours from `iat` to `exp`, which the issuer's 1-hour default rejects. The **Microsoft Entra** tile in the Claude Console's **Connect workload** wizard sets `7500` and cannot be told otherwise during creation. Forcing a fresh token is not an option, because Azure caches each resource's token for that window and has no early refresh.

*Fix:* edit the issuer on the **Issuers** tab of the Workload identity page, or update it through the Admin API, and set `max_jwt_lifetime_seconds` to `86400`.

**Check the token version you selected.** The wizard's **Token issuer** selector defaults to v1, for tenants whose existing registrations emit v1.0 tokens. Tokens with `"ver": "2.0"` call for **v2.0 (login.microsoftonline.com)**, and the registered `issuer_url` must equal the token's `iss` exactly.

**Check the rule's match.** The federation rule should carry the managed identity's object ID under `oid` and your tenant ID under `tid`. With v2.0 tokens, `audience` is the client ID GUID of the app registration that represents the Claude API. Compare it with `aud` in a decoded token.

**What the lifetime fix costs.** With `86400` in place, a leaked Entra token can be exchanged for longer than it could under a shorter limit. A tight `oid` match restricts which identities can exchange a token, and the response to a leak is to disable the federation rule.